**The upstream MCP server's cert comes from a public CA. Which setting does the Claude Enterprise tunnel proxy need for an `https://` route to it?**

Set `upstream.tls.include_system_cas` to `true`. That setting applies when the route's internal URL uses `https://` and the server's certificate authority (CA) is either public or one that you added to the proxy's image. Dots mean nested keys, so on Docker Compose, `config/mcp-proxy.yaml` gets:

```yaml
upstream:
  tls:
    include_system_cas: true
```

In chart values, the same block goes under `gateway.config`. If an `upstream` key exists already, reuse it, and keep what your other servers need, since all routes share the proxy settings. Any other private CA calls for `upstream.tls.ca_file` instead.